`/demand-intake` receives a pre-populated handoff from inbound triage in the litigation-legal plugin of Anthropic's anthropics/claude-for-legal repository when the response to an inbound demand is itself an outbound demand, known as a counter-demand. The resulting outbound demand lives in `demand-letters/`, the plugin's folder for outbound demands, and carries a cross-link back to the `inbound/` folder of the item that prompted it.